Self-reset of the Inference hooks circuit breaker (Claude Enterprise) works through background probes. Anthropic begins checking 3 minutes after the trip and sends your AI security server a test request at most about once per minute, with no user request involved. A valid verdict resets the breaker and resumes enforcement, whether it says allow or deny. Anything else leaves the breaker tripped while the checks go on. Since the test request is a prompt, a server built only for files has to answer it as well. The probes run only while Inference hooks settings remain unchanged since the trip.